Reading through logs from a chess training site, a developer spots only shell commands and file edits. He had asked Claude for a Python rating calculation and wonders whether he must add a Python tool or set up an interpreter himself.

Nothing extra is needed. The code execution tool on the Claude API runs in a sandboxed container that has Python pre-installed. The tool offers two capabilities, file operations and Bash commands, and Python work is done by pairing them: Claude writes the script with the file operations sub-tool, then runs it with a Bash command. The edits and shell calls in his logs are the Python calculation.

This request, made with the Python SDK, is enough:

```python
import anthropic

client = anthropic.Anthropic()

response = client.messages.create(
    model="claude-opus-5-6",
    max_tokens=4096,
    messages=[{"role": "user", "content": "Write and run a Python script that simulates rating changes over 200 games"}],
    tools=[{"type": "code_execution_20250825", "name": "code_execution"}],
)
```